**Worked example: taking a Claude plugin from personal tool to library item**

Dana works in sales operations at a company on a Claude Team plan. She created a plugin in Customize that bundles the skills she uses to prepare weekly reports, and she now wants anyone at the company to be able to install it.

Sharing would give the plugin to specific people while leaving Dana in control. Her goal fits publishing, which Team and Enterprise plans offer for plugins a member uploaded or created in Customize. Publishing puts the plugin in the organization's library and hands it to the organization, which manages it afterward.

She goes to Customize > Plugins, opens the plugin and clicks "Publish to org." Because her company requires review, she is asked how it should be offered: Available to install, Installed by default, or Required. She proposes Available to install, which the reviewer may change, adds optional release notes and submits.

The plugin's status reads pending. Dana keeps using and editing her own copy in the meantime, and she could withdraw the submission if she wanted to. The status then switches to changes requested, shown with the reviewer's note, which she addresses. When the plugin is approved she receives an email, and the status reads published.

A month later she improves one of the skills. To get that change to her colleagues, she publishes the plugin again. The new version goes through the same review, and everyone who uses the plugin stays on the approved version until the update is approved.